Someone who has finished a written document in Claude and now needs slides on the same subject can skip describing the project a second time. Asking "Turn this Claude Doc into a six-slide deck" has Claude make the new piece out of the existing one. This works because Claude can build one artifact, the work it keeps in the panel beside the chat, from another.